**`Ctrl+Y` and `Alt+Y` in the Claude Code prompt**

`Ctrl+Y` pastes deleted text in the Claude Code prompt. It inserts whatever was last removed with one of the word or line deletion shortcuts, such as `Ctrl+K`, `Ctrl+U`, or `Ctrl+W`. `Alt+Y` is its companion: pressed after `Ctrl+Y`, it cycles through previously deleted text, known as the paste history. On macOS, `Alt+Y` requires the Option key to be configured as Meta in the terminal.